**Q: Which Google APIs need enabling, and which variables does Anthropic's `customer-bucket-setup-gcs.tf` expect?**

Three services and five variables. The file, downloaded from the Claude Console, creates the Google Cloud bucket for customer-owned storage in Enterprise Frontier Safeguards (beta). From the folder holding it, sign in twice, enable the services, then run Terraform:

```bash
gcloud auth login
gcloud auth application-default login
gcloud services enable storage.googleapis.com --project acme-claude-storage
gcloud services enable cloudkms.googleapis.com --project acme-claude-storage
gcloud services enable iam.googleapis.com --project acme-claude-storage

terraform init
terraform apply \
  -var "project_id=acme-claude-storage" \
  -var "project_number=123456789012" \
  -var "organization_id=8a3f2c1e-5b7d-4e9a-a1c6-2f4e8d0b7c35" \
  -var "bucket_name=acme-claude-retention" \
  -var "region=us-east5"
```

These values are examples. Put your project ID after `--project`, and copy the two `terraform` commands from the Claude Console dialog, which shows them with your own values. On the first apply, confirm only a plan of `Plan: 42 to add, 0 to change, 0 to destroy.`